A developer building on Claude Managed Agents (beta) might want the agent to run a script that calls Claude, and might plan to supply a key for that purpose. That plan should be dropped. No environment, which is the sandbox configuration an agent runs in, is an exception: the agent should not hold an API key or an access token for the Claude API. Storing the secret in a vault does not change the answer.